**Startup sequence of the Rust MCP tutorial client**

The Rust client from the Model Context Protocol (MCP) "Build an MCP client" tutorial does three things when launched. It starts the specified MCP server and connects to it. It prints the negotiated protocol version along with the tools that server offers. It then opens an interactive chat session for entering queries, seeing tool executions and getting responses from Claude; without an `ANTHROPIC_API_KEY` it stops before this step. Connecting to the weather server prints a line like:

```text
Connected over protocol 2026-07-28 with tools: ["get_alerts", "get_forecast"]
```